Front-end developer Lucas always opens his pull requests as drafts so that teammates don't review half-finished work. He notices that his colleagues' pull requests get automatic help from Claude, while his own sit with failing checks.

The help comes from PR Steward, a Claude Code feature that works on GitHub pull requests, and a draft is one of the kinds of pull request that it doesn't start on. This is worth checking early, because some causes of PR Steward not starting leave nothing on the pull request to explain them.

Lucas has two routes. For a pull request that is finished, he marks it ready for review. If he wants PR Steward to work on pull requests while they are still drafts, the option to look at is **Include your draft PRs**.